**Keeping a page stable when it runs Zoom Probe SDK diagnostics**

Stable page behavior depends on more than starting diagnostics correctly, in the view of the Zoom plugin for Claude, a partner-built plugin in anthropics/knowledge-work-plugins for planning, building, and debugging Zoom integrations. After validating the `zoom/probesdk-web` sample, its Probe SDK notes singled out one group of methods as critical to that stability: the Zoom Probe SDK's methods for cleanup and for stream lifecycle.